Citations, the Anthropic feature that lets Claude reference the exact passages of source documents behind its answers, was generally available on two platforms at its announcement dated June 23, 2025: the Anthropic API and Google Cloud's Vertex AI. An update to the announcement, dated June 30, 2025, stated that Citations was now also available in Amazon Bedrock.